**Closing an NCR with `ncr-writeup`**

The `ncr-writeup` skill in Claude for Manufacturing treats closing a nonconformance report (NCR) as the user's decision, never its own. When the user says something like "close NCR-2026-0141," the skill has Claude read that row of the Quality Register, set `status: closed` with `closed_at` and `closed_by` as the user gave them, and republish. Claude is also told to say that this closes the NCR in the register only. The NCR in the plant's quality system is closed by whoever owns it.